Where does the external id come from that the IAM roles of an Enterprise Frontier Safeguards (EFS) S3 stack require each time they are assumed? It is built from the Anthropic organization id, which is why an AWS Organizations id or any altered value shuts Anthropic out. That id, for example a lower-case hyphenated UUID, goes in `OrganizationId` exactly as given. The bucket's own name has a matching rule: reuse what was typed in the Claude Console, or what the registering company was told. It may contain lower-case letters, digits and hyphens, never dots, and it goes in `BucketName`.